**How to read an invention screen memo**

The invention screen memo is the output of `/ip-legal:invention-intake`, a first-pass screening skill in the ip-legal plugin of Anthropic's claude-for-legal repository. Read it in this order.

**1. Start with the bottom line.** The memo opens with PURSUE, INVESTIGATE or DECLINE and a one-sentence reason in plain language. PURSUE means "passes the initial screen, investigation warranted," so a prior-art search and attorney review should follow; it does not mean "patentable." INVESTIGATE means more information, specialist review or a question to the inventor is needed, and the memo must name that open item.

**2. Look for an urgency line.** If the screen found a US public disclosure within the past year, or any public disclosure with foreign rights in scope, the skill has Claude follow the bottom line with: "Time-sensitive — US bar runs [date], foreign rights already at risk."

**3. Go through the table.** Six rows cover novelty signals, obviousness flags, § 101 eligibility (US subject-matter eligibility), public disclosure / bar dates, detectability and strategic value. Each has a ✓, 🟡 or 🔴 verdict and one line of reasoning.

**4. Read the open questions.** These are the things that would change the answer.

**5. Pick a next step.** The closing decision tree lists five, each paired with a draft that Claude offers to write:

- Commission the prior-art search: a request covering claim concepts, inventors, technology classification and known references.
- Go back to the inventor: follow-up questions on the open items.
- Route to outside counsel for § 101 or patent-vs-trade-secret judgment: a transmittal summarizing the findings.
- Decline: the standard inventor thank-you, with the disclosure archived alongside the reason.
- Flag for trade secret instead: a note to whoever owns trade-secret classification.